**An occasional long pause in a pair-programming session**

*Experienced asker:* Our coding assistant on the Claude API uses compaction, which swaps older turns for a model-written summary. It fires at a token threshold. Most replies are prompt, then one lags badly. Can users be spared that?

*Answer:* The lagging reply is probably the request that crossed the threshold: it writes the summary first, so that turn waits for an extra generation. Where an on-demand form of compaction is offered, you can move this work off the user's path. Send it as a separate background request while the context still has room; it returns the summary and no turn waits. Confirm that the form is available for your setup, check recall on your eval, and review compatibility first if you use a message thread.